# How to Load, Filter and Binarize scATAC-seq Data for PeakVI

These steps follow the PeakVI reference (`atac_peakvi.md`) in the scvi-tools skill of Anthropic's Bio-Research plugin. PeakVI is a scvi-tools model for single-cell ATAC-seq data. In the code, scanpy is imported as `sc` and NumPy as `np`.

**1. Read the matrix.** 10x Genomics Cell Ranger ATAC output is a peak-cell matrix, usually in filtered_peak_bc_matrix format. Use whichever reader matches the file:

```python
adata = sc.read_10x_h5("filtered_peak_bc_matrix.h5")
# Or from mtx format
adata = sc.read_10x_mtx("filtered_peak_bc_matrix/")
```

If the data lives in ArchR or Signac, export it from R first and then read the exported files in Python. ArchR offers `saveArchRProject`; from Signac, export the peak matrix and metadata.

**2. Compute quality metrics.** On ATAC data, scanpy's `n_genes_by_counts` counts peaks per cell and `total_counts` counts fragments per cell. Copy them into columns with fitting names:

```python
sc.pp.calculate_qc_metrics(adata, inplace=True)
adata.obs['n_peaks'] = adata.obs['n_genes_by_counts']
adata.obs['total_fragments'] = adata.obs['total_counts']
```

**3. Filter cells and peaks.** Retain cells with more than 500 peaks. Drop cells with 50,000 peaks or more, since these are potential doublets. Then keep only peaks that are accessible in at least 10 cells:

```python
adata = adata[adata.obs['n_peaks'] > 500].copy()
adata = adata[adata.obs['n_peaks'] < 50000].copy()
sc.pp.filter_genes(adata, min_cells=10)
```

**4. Binarize.** PeakVI works with binary accessibility. Unless the matrix is already binary, convert it before training:

```python
adata.X = (adata.X > 0).astype(np.float32)
```